**Q: If I set `USER-AGENT` in capitals on the Anthropic Python client, does my value replace the SDK's own, or do both get sent?**

On version 1 of the Anthropic Python SDK, yours replaces it:

```python
client = Anthropic(default_headers={"USER-AGENT": "my-app/1.0"})
```

This client sends only `USER-AGENT: my-app/1.0`. Earlier versions sent `User-Agent: Anthropic/Python ...` alongside it.

HTTP header names are case-insensitive, and v1 treats them that way everywhere it merges headers. An entry in `default_headers`, `extra_headers`, `with_options(default_headers=...)` or the `ANTHROPIC_CUSTOM_HEADERS` environment variable replaces a header of the same name whatever its casing, and that includes the headers the SDK sets itself.